MCP tunnels on Claude Platform aren't managed with an API key. Managing them takes an access token with the `workspace:manage_tunnels` scope, which you obtain through Workload Identity Federation. The Claude Console applies its own rule based on organization role: only the admin role can manage tunnels there, while organization developers have view access and can't make changes.